While setting up notifications for his sales team's calls, Rashid finds that Zoom first sends his new receiving address a test message and expects a particular reply. This is the `endpoint.url_validation` challenge, which is required for new subscriptions. The meeting dashboard example in the Zoom plugin (anthropics/knowledge-work-plugins) answers it at the top of `POST /webhooks/zoom`, before the signature check runs.

```javascript
if (req.body.event === 'endpoint.url_validation') {
  const hash = crypto
    .createHmac('sha256', process.env.ZOOM_WEBHOOK_SECRET)
    .update(req.body.payload.plainToken)
    .digest('hex');
  return res.json({
    plainToken: req.body.payload.plainToken,
    encryptedToken: hash
  });
}
```

The handler takes `payload.plainToken`, computes its HMAC-SHA256 hex digest using `ZOOM_WEBHOOK_SECRET`, and replies with JSON holding two fields. `plainToken` echoes the original value, and `encryptedToken` carries the hash. The `return` ends the request there, so the challenge never reaches signature verification.